An individual who pays for a Claude subscription and also wants to use the Claude API can get credits toward the API as part of a plan. Those credits are provided on a monthly basis to subscribers of the Ultra plan, Anthropic's paid Claude plan for individual consumers, where the benefit is listed as monthly API credits.